**Environment variables that stop file transfers in Claude Code**

`DISABLE_TELEMETRY`, `DO_NOT_TRACK`, and `CLAUDE_CODE_DISABLE_NONESSENTIAL_TRAFFIC` each stop connector file transfers in Claude Code. When any one of them is set, Claude Code doesn't transfer files in that session between Claude and an MCP server's tool, and Claude shows no error. Unset all three. File transfers use the experimental MCP extension `io.modelcontextprotocol/files`.